To lock in a lower price on extra Claude usage, open claude.ai/settings/usage, which is the Usage page under Settings, and click "Buy usage." Pick a size, such as $50, $250, or $1000, then confirm. Checkout applies the matching discount on its own. This procedure buys a usage bundle, and it works on Pro, Max, Ultra, and Team plans provided usage credits have already been enabled.